The head of procurement at a manufacturing company in Nagoya received a request from the legal department for a new research tool that connects to Claude. His first question on any such request was who had built the thing, since the vendor's name goes on the approval form.

The tool was Legal Brain Agent, a plugin on the Claude marketplace that works through an MCP server, the component that connects Claude to a Japanese legal database. Its listing names the developer as Bengo4.com and describes that company as "Japan's leading legal platform." He wrote Bengo4.com in the vendor field and marked the "leading" label as the listing's characterization rather than an independent ranking. He also noted that the service needs a paid Legal Brain Agent contract.